The infringement-triage skill is part of the IP Counsel Plugin (`ip-legal`) in Anthropic's claude-for-legal GitHub repository. Given an apparent infringement, it decides among four responses: ignore it, send a soft letter, send a cease-and-desist letter, or file. As with everything else the plugin produces, the result is a draft for attorney review, and the lawyer verifies it and makes the decision.